Moving a customer's traffic into a newly created workspace is how a platform gets Enterprise Frontier Safeguards (EFS) for a customer whose current linked workspace can't take it. Each linked workspace belongs to one customer's user profile. One condition that forces this move is Legacy zero data retention, abbreviated Legacy ZDR: EFS can't be switched on in a workspace that is on it, so the replacement has to be a new linked workspace for that customer.